# Decision guide: choosing a Claude Code metric for a usage question

Claude Code exports metrics and events through OpenTelemetry. Start from the question, then pick the signal.

**"Where are the tokens going?"** Choose `claude_code.token.usage`. It can be split by token `type`, by user, team or model, and by `skill.name`, `plugin.name` or `agent.name`, so heavy consumption can be traced to a particular skill, plugin or agent.

**"How much code is being changed?"** Choose `claude_code.lines_of_code.count`. It tracks additions and removals as a productivity measure and breaks down by model.

**"Is Claude Code affecting how the team ships work?"** Choose `claude_code.commit.count` together with `claude_code.pull_request.count`, which indicate the impact on development workflows.

**"How many people are active on each surface?"** First set this variable, which adds the `app.entrypoint` attribute to both metrics and events:

```bash
export OTEL_METRICS_INCLUDE_ENTRYPOINT=true
```

Then count distinct `user.account_uuid` values for each entrypoint. Which data you count on depends on what you export:

| You export | Count on |
| - | - |
| Events | `claude_code.user_prompt` |
| Metrics only | `claude_code.token.usage` |

The count has two blind spots: `user.account_uuid` doesn't identify people in Claude Tag channel sessions, and it is missing when a session has no Claude account.

**"Can session totals stand in for active users?"** They can't. `claude_code.session.count` increases when a single person starts many sessions and when a session gets no prompt, and no active user is added in either situation.